"I'll grab it from the dashboard when I deploy," a developer tells her co-founder, closing the dialog on the credential for their wedding-toast drafting app. At deploy time there is no full value to grab.

The Claude Console shows a Developer API key in full exactly once, when the key is created. The copy has to happen at that moment, and the key should go somewhere safe, a secrets manager being one example. For a key that was never saved or has been lost, the remedy is a new one. She returns to `platform.claude.com/keys/api-keys`, clicks **Create key**, names the key, and chooses its **Expires**, **Linked account** and **Scope** settings. This time she pastes the value into the team's secrets manager before leaving the screen.